**Q: Can I get a script in between Claude Code deciding to use a tool and that tool actually running?**

Use the PreToolUse hook. A hook is a command that Claude Code runs automatically on an event, and PreToolUse fires after Claude chooses a tool but before the tool executes. Anthropic's December 11, 2025 hooks article calls it the most commonly used hook. Your script can inspect the planned action and then approve it, block it, request user confirmation or modify the parameters. A matcher filters which tools trigger it. Here the matcher `"Write"` limits the hook to file writes:

```json
{
  "hooks": {
    "PreToolUse": [
      {
        "matcher": "Write",
        "hooks": [
          {
            "type": "command",
            "command": "/path/to/validate-file-path.sh"
          }
        ]
      }
    ]
  }
}
```